A large document placed in the system prompt is a typical thing to cache by hand with the Claude API. In TypeScript, the prompt is converted from a string into a one-element array of text blocks, and that element is given a `cache_control` property with `type: "ephemeral"`. Marking a block this way on `client.messages.create` is manual cache control applied to `system`.

```typescript
// plain string
system: "You are an expert on this large document...",

// array of text blocks, marked for caching
system: [
  {
    type: "text",
    text: "You are an expert on this large document...",
    cache_control: { type: "ephemeral" },
  },
],
```